A single `cache_control` marker on the final system text block of a Claude API request caches two things as one prefix: the tool definitions and the system prompt. Prompt caching covers the rendered prompt up to the breakpoint, and tools render before system, so they fall inside it.

```json
"system": [
  {"type": "text", "text": "<large shared prompt>", "cache_control": {"type": "ephemeral"}}
]
```

With this marker in place, any tools in the request are cached together with the system text.